**Q: Experienced with Vertex AI, new to Anthropic's C# SDK. Does it handle Workload Identity Federation, and when did that land?**

It landed in version 0.4.0 of the Anthropic C# SDK's Anthropic.Vertex package, the package for using Claude through Vertex AI, released on 2026-05-05. That release added three authentication features to the client at once:

- Workload Identity Federation
- interactive OAuth
- auth profiles

The release before it, 0.3.0 from 2026-04-10, predates all three. If your C# project pins Anthropic.Vertex to 0.3.0 or an earlier version and you want any of these features, upgrade the package; 0.4.0 is the version that introduced them.